Claude for legal teams is positioned by Anthropic as doing the first pass on three kinds of work: contracts, regulatory change, and renewals. The stated aim, on the page at claude.com/solutions/legal, is that a legal team can then spend its time on the decisions that need a lawyer. Anthropic also says there that a lawyer stays in charge of the work and judgment.